**How to set up and clear an inbox with the Zoom Contact Center API**

These steps use the Inboxes endpoints that the Zoom plugin for Claude (in Anthropic's knowledge-work-plugins repository) lists for the Zoom Contact Center API. Paths follow `https://api.zoom.us/v2`, and operation IDs are in parentheses. Scopes are defined per operation, so check each operation's page on the Zoom API Hub before implementing it.

1. **Create the inbox.** Send POST to `/contact_center/inboxes` (`inboxCreate`). GET on that path lists inboxes (`listInbox`).
2. **Review or change it.** Use GET (`getInbox`) or PATCH (`inboxUpdate`) on `/contact_center/inboxes/{inboxId}`.
3. **Give queues access.** POST to `/contact_center/inboxes/{inboxId}/queues` (`assignInboxQueues`). GET shows the access queues (`listInboxQueues`), and DELETE removes them (`unassignInboxQueues`).
4. **Give users access.** POST to `/contact_center/inboxes/{inboxId}/users` (`assignInboxUsers`), check with GET (`listInboxUsers`) and unassign with DELETE (`unassignInboxUsers`).
5. **Adjust email notifications.** Read the list with `GET /contact_center/inboxes/{inboxId}/email_notifications` (`Getinboxemailnotificationlist`). Update with `PATCH /contact_center/inboxes/{inboxId}/email_notification` (`Updateaninboxemailnotification`), which drops the final "s".
6. **Read or delete messages at the right level.** For the account, `/contact_center/inboxes/messages` takes GET (`listInboxesMessages`) and DELETE (`inboxesMessagesDelete`). For one inbox, `/contact_center/inboxes/{inboxId}/messages` takes GET (`listInboxMessages`) and DELETE (`inboxMessagesDelete`). One message is removed with `DELETE /contact_center/inboxes/{inboxId}/messages/{messageId}` (`inboxMessageDelete`).
7. **Delete inboxes.** Send DELETE to the collection path `/contact_center/inboxes` (`inboxesDelete`). The plugin's inventory shows no DELETE on `/contact_center/inboxes/{inboxId}`.